**Any switch that holds tool arguments to my `input_schema`?**

*Bouncing malformed calls back with error results works, but I'd rather prevent them. Is there a setting in the Claude API, or is it all down to prompting?*

There is a setting, and the feature is called strict tool use. Add `strict: true` to your tool definitions to have the tool inputs follow your schema. The inputs in question are the `input` objects in Claude's `tool_use` blocks, and the schema is the tool's `input_schema`.

Keep your error path for client tools anyway. A tool can still throw while it runs, for example on a network error, and you report that with a `tool_result` block whose `is_error` is `true`.